**Q: Sweep plot lines in eval-audit-and-sweep: sort points by x value or something else?**

Sort them by effort. The eval-audit-and-sweep skill in Anthropic's anthropics/cwc-workshops repository says to connect a model's points in effort order (low, medium, high) rather than in x-value order. Each line plots pass rate against a per-task average such as cost or output tokens for one model and one thinking state. The skill's reason is that cost and tokens aren't always monotone in effort, and whenever they aren't, a line joined in x-value order zigzags. Its example matplotlib skeleton, which is meant to be adapted rather than copied verbatim, sorts by effort before plotting:

```python
pts = sorted(cells_for(model, thinking), key=lambda r: EFFORT_ORDER[r.effort])
xs, ys = [p.x for p in pts], [p.pass_rate for p in pts]
```